**Q: Leadership wants to know what happens to our staffing plan if more people quit than we assumed. Can Claude show me the effect without my comparing tabs by hand?**

Yes, this is a what-if scenario, and Claude for Excel runs them. You change an assumption, and Claude recalculates and summarizes what shifted across departments, totals and downstream calculations.

Claude Academy's HR headcount planning tutorial used this prompt:

```
Update the plan to assume 15% attrition instead of 10%. Show me what changes across departments.
```

Claude updated the model and returned a before/after comparison by department, which shows the teams that are hit hardest. A prompt like this one changes the assumption in the workbook itself. Claude for Excel is available on all paid plans.